A market research agent used to run on Claude Haiku 4.5, where it paced long jobs against the room it had left. Its developer is moving it to Claude Opus 4.5 or a later Opus model and assumes the same running tally will reach the new model.

It won't. That tally is context awareness: tags that the Claude API injects to tell a model its total context window and remaining capacity. Claude Sonnet 4.5 and Claude Haiku 4.5 are the only recipients, so no Opus model gets them. The tags are also not something a developer sends.

To give a model an explicit budget, Claude Platform offers task budgets. The feature is in beta and works only on models that support it, so the developer should confirm that the chosen model is supported before building the agent's pacing around a task budget.